A grayed-out entry in your Claude skills list with a colleague's name shown as owner is a skill that the colleague shared with you directly, and it stays gray until you enable it. That kind of share also generates a link, which opens the item for anyone included in the share. On Enterprise plans, a skill sent to a group you belong to is likewise grayed out for every member. Both cases come from skill sharing, a Team and Enterprise feature.